**`boss-urgent-watcher.ts`**

`boss-urgent-watcher.ts` is the simple notification listener in the email-agent demo from `anthropics/claude-agent-sdk-demos`. Its id is `boss_urgent_watcher` and its event is `email_received`, which fires when new mail arrives. The TypeScript handler acts only on mail from "boss@company.com" with one of four words in the lowercased subject, then notifies at high priority and stars the message.

```typescript
if (!email.from.includes("boss@company.com")) return;

const subject = email.subject.toLowerCase();
const isUrgent = subject.includes("urgent") ||
                 subject.includes("asap") ||
                 subject.includes("important") ||
                 subject.includes("critical");

if (!isUrgent) return;

await context.notify(`🚨 Urgent email from boss: "${email.subject}"`, {
  priority: "high"
});

await context.starEmail(email.messageId);
```